A beekeeping advice app built on Claude runs every test question three times. Its developer saves each conversation as `output.txt`, so later runs overwrite earlier ones and nobody can reread what was said.

The eval layout used by `/claude-api build-eval` gives every case and repetition its own trace, a file holding the complete conversation. It is named `traces/<id>_rep<k>.json`, where `<id>` identifies the case and `<k>` the repetition. Inside is a JSON list of turns shaped `{role, content, thinking?, name?, attachments?}`, with the last three fields optional. `role` takes one of five values: `system`, `user`, `assistant`, `tool_call` or `tool_result`.

```json
[
  {"role": "system", "content": "You advise hobby beekeepers."},
  {"role": "user", "content": "Why are my bees clustering outside the hive?"},
  {"role": "assistant", "content": "They are probably cooling the hive on a hot day."}
]
```

Without these files, the report offers no click-through and the app's behaviour can't be audited.